**Will adding `thinking` switch on something new?**

*Our Claude API requests to Claude Haiku 5.5 have no `thinking` parameter. To clear a "bound to a different conversation" 400, I need `"drop_block"`, which lives inside it. I'm worried that adding it turns thinking on for the first time.*

It doesn't. Models with preserved thinking, Claude Haiku 5.5 among them, already think adaptively when the parameter is absent. Adding it with `type` set to `"adaptive"` therefore changes only the handling of invalid thinking blocks, which the API now drops:

```json
{
  "thinking": {
    "type": "adaptive",
    "block_binding": {
      "prefix_mismatch_behavior": "drop_block"
    }
  }
}
```

Send the beta header `anthropic-beta: thinking-binding-controls-2026-08-01` with it. Requests that explicitly turn thinking off are a separate case: remove the thinking from the history manually for those.